A help desk technician at a community college, Devon, is writing a one-page tip sheet for faculty who want faster ways to launch the Claude app on their iPhones. He has started three separate drafts and is unsure which label staff should look for in each long list of options.

One name covers all three cases. The shortcuts for Claude for iOS on the Lock Screen, in the Control Center and on the Action button use the same item, "Open Claude." Only the route to the list differs. For the Lock Screen, staff click an empty area on one of the two bottom circular slots while customizing. For the Control Center, they tap "Add a Control." For the Action button, they click "Choose a Control..." in Settings. They then scroll to "Open Claude." Devon's sheet should also say that these features are available on iOS 18 and above.